Code that parses Claude API rate limit headers meets approximate token counts and timestamps. Counts of tokens left before rate limiting are rounded to the nearest thousand, and that applies to all the token headers ending in `-remaining`, for example `anthropic-ratelimit-output-tokens-remaining`. The moment a limit returns to full capacity is expressed as an RFC 3339 time rather than a number of seconds, in the headers ending in `-reset`, for example `anthropic-ratelimit-tokens-reset`.